**Q: Agent view already shows me all my sessions at once. Does it hand out the tasks too, like a project does?**

No. Agent view in Claude Code is a screen for following several local sessions side by side. It helps you keep track of them, but launching each session and giving it a task remains your job.

A Claude Code project (Projects, in public beta) moves that job to Claude. You describe what needs doing in one ongoing conversation, and Claude starts a thread for each task, tracks it, and gives every thread the same starting instructions. Use agent view when you want to direct local sessions yourself and watch them together, and a project when you want Claude to do the coordinating.